**New admin here. One of our workspaces is flagged as not meeting a requirement for our Anthropic program. What do I click to get it working?**

You give a Claude Console workspace access to a program by making it meet the program's requirements. Signed in as an organization Admin, follow these steps:

1. Open the workspace.
2. Select "Manage," then "Programs."
3. Check the Qualifications panel to see which requirement is unmet.
4. Fix that requirement. For the Cyber Verification Program, this means turning on data retention under Manage, then Privacy controls.
5. Select "Rerun."

Once the requirements are met, the program shows Active for that workspace.